A volunteer who maintains a food-bank shift planner also uses Claude at her day job, on the same laptop. Her worry is running Terraform one evening and creating the charity's resources in her employer's account.

The Anthropic Terraform provider guards against this with its organization pin, the `organization_id` argument. On the Claude API every provider block requires it; the cloud platforms use other arguments. The ID appears in the output of `ant auth status` and on the Organization settings page in the Claude Console.

```hcl
provider "anthropic" {
  organization_id = "00000000-0000-0000-0000-000000000000"
}
```

Before planning or applying anything, the provider confirms that its credentials belong to that organization. If she is signed in with work credentials, it stops with an error that names both organizations and says "refusing to plan or apply". The message offers two fixes: use credentials for that organization, or update `organization_id`.